# Test plan: refresh behavior in a Claude sign-in client

These cases exercise an app that uses signing in with Claude (a Beta Service) with the `offline_access` scope, which provides a refresh token. Each one simulates the token endpoint's reply and states what the app must do. Assume the person approved `openid email profile offline_access`.

| # | Setup | Expected behavior |
| --- | --- | --- |
| 1 | A refresh succeeds | The app stores the new `refresh_token` and discards the old one, which has stopped working with no grace period. |
| 2 | Two tasks want a refresh at once | One request goes out at a time. A replaced token is never resent, because doing so might end the newest tokens too. |
| 3 | The reply is a 429 or 5xx with `retry-after` | The app waits at least that long, then retries with the same `refresh_token`. |
| 4 | No response arrives | The app retries with the same `refresh_token`. |
| 5 | The retry returns `invalid_grant` | The first request had completed. The app signs the person in again. |
| 6 | The app sends a narrower `scope` | The value contains only scopes that the person approved. |
| 7 | The next refresh omits `scope` | The app handles every approved scope that's still turned on for it, despite case 6. |
| 8 | A switch from ES256 to RS256 has taken effect | The app validates an RS256 ID token, although the person signed in before the switch. |

Case 6 can use these parameters, in addition to client authentication:

```
grant_type=refresh_token
refresh_token=<stored refresh token>
scope=openid
```

Case 8 holds because a refresh follows the signing algorithm currently set for the app in the Claude Console.